Candidate shortlisting, meeting preparation and pipeline reviews are the recruiting decisions that one Claude marketplace listing says can go faster once recruiting data is accessible from Claude. The claim appears in the listing for Manatal, whose plugin brings Manatal's data into Claude and is billed as "Your AI recruiting assistant, inside Manatal."